Exactly 20 keepers and guides show up in a zoo's training overview, a suspiciously round number for a park where many more took Claude courses.

Twenty is the default page size when the Admin API lists Claude Academy enrollments. The `limit` parameter accepts any size from 1 to 1,000:

```http
GET /v1/organizations/academy/enrollments?limit=1000&order_by=updated_at&order=asc
```

A larger page may still not hold everything, so the code has to follow the pages. Each response includes `next_page`. Send that value back as the `page` parameter, and repeat the same filters and order, which here means keeping `order_by=updated_at` and `order=asc` on every follow-up request. The loop ends when `next_page` comes back as `null`, the mark of the last page.